Update Service Account Workspace Member is an endpoint in the beta organization API of the Claude API. It changes the role that a service account holds in one workspace. The method is POST, and the path carries both the workspace ID and the service account ID:

```
POST /v1/organizations/workspaces/{workspace_id}/service_accounts/{service_account_id}
```

The caller needs an OAuth access token with the `org:admin` scope, because Admin API keys are not accepted here. Only explicit memberships can be updated through this path.